**Identifying the individual behind a request that a customer's organization pays for**

When a customer pays for a Claude API request through Linked billing (in beta on Claude Platform), the profile ID on that request points to the organization's linked user profile, not to the employee who caused it. You can still let Anthropic know which person was involved. Pick an opaque identifier for that person, one that isn't their phone number, email address or name, and send it in `metadata.user_id` alongside the organization's profile ID.